Expiry dates go into a shared calendar at a small radio station, and its developer wants to add whichever certificates come out of linking Claude to a private playlist server. She needs to know how many there are and how long each lasts.

The quickstart for MCP tunnels on Claude Platform, a research preview feature, creates two with OpenSSL, both using RSA 2048 keys:

- A certificate authority (CA) that she controls: `data/ca.crt` with key `data/ca.key`, subject `/CN=mcp-tunnel-ca`, generated with `-days 3650`.
- A server certificate signed by that CA: `data/tls.crt` with key `data/tls.key`, generated with `-days 90`.

The 90-day server certificate is the one that expires first. The proxy, the container that routes requests to her MCP server, uses it to terminate inner TLS. The CA certificate is what she adds to the tunnel in the Claude Console.